Three agents built by different freelancers are being joined into one film-production assistant: a scheduler that hands out work, a location scout and a budget drafter. On Claude Managed Agents, the scheduler is the coordinator and the other two form its roster, the agents that it works with. The scheduler's `model` pins the serving geography with `"inference_geo": "us"`, the scout uses `"global"`, and the drafter sets nothing.

That mix is not allowed. Multiagent rosters must be geo-uniform: the coordinator's pin and every roster member's pin must all be the same value, or all be unset. An unset member beside a pinned coordinator does not qualify.

One fix is to give all three agents the same pin:

```json
{"id": "claude-opus-5-6", "inference_geo": "us"}
```

The other is to remove `inference_geo` from all three, so that each model request follows the workspace's default inference geo when it is served.